**Since the browser runs in my own environment, can I treat what Claude reads from pages as safe input?**

No. Running the browser yourself doesn't change where the content comes from. With the browser use tool (`browser_toolset_20260801`) in the Claude API, Claude reads and acts on live webpages, and that has two consequences. First, everything that a page supplies is untrusted input, including the content that comes back from a call such as `read_page`. Second, the actions that Claude takes can have real effects, because a call such as `left_click` is executed by your application on a live page. Review the security considerations for the browser use tool before you deploy an application built on it.